Table rows running into the text beneath them, chart x-axis labels cut off at the bottom, a title or legend sitting on top of other content, and footer/source text colliding with the main body are all defects to hunt for on every slide. More broadly, the rendered image is scanned for overlapping text, truncated text, charts escaping their containers and content crossing between quadrants. This mandatory visual review is defined in fsi-strip-profile, Anthropic's company profile skill in the investment-banking plugin of anthropics/financial-services.